**Stepping back from Opus 5.5 to Opus 5**

Reasoning written by Claude Opus 5.5 goes unused when the conversation moves to Claude Opus 5, whose readable thinking blocks come only from itself and from Claude Opus 4.8, Sonnet 5, Haiku 4.5, and earlier Opus, Sonnet, and Haiku models. Claude Fable 5.1 reasoning is likewise dropped on Claude Fable 5. Besides that earlier group, Fable 5 and Claude Mythos 5 accept only each other's blocks, Opus 5 blocks, and Claude Mythos Preview blocks.